**Doesn't all progress update text sit behind the `thinking-display-updates-2026-08-18` beta? We run Claude Sonnet 5.5.**

Not all of it. The beta is required for thinking `display: "updates"`, but Claude Sonnet 5.5 has a second route on the Claude API: thinking `type: "between_tools"`. It needs no beta. The response then contains no reasoning blocks, and each `thinking` block that has text is a progress update, meaning a note Claude wrote ahead of a tool call.

Two details still apply to your rendering code. An update block can be empty, in which case you show nothing. Claude Sonnet 5.5 also treats only notes longer than a sentence or two as progress updates, so shorter remarks continue to arrive as `text` blocks.